Anthropic's on-demand webinar "How legal teams can get started with Claude" includes a topic called "Where Claude fits in legal work." In that part, viewers see Claude take the first pass on a contract review, on research and on drafting. Claude is shown doing this work from systems that legal teams already use.